**After an acquisition we're migrating our Claude workload to the parent company's organization. Same code, `prefix_mismatch_behavior` never set, no errors so far. Can I skip retesting thinking behavior?**

That clean record doesn't transfer. With the field unset, one result promises nothing about later requests, and that explicitly includes requests moved to a new organization or cloud account. Except on Claude Opus 5.6, Claude Sonnet 5.6, Claude Fable 5.2, Claude Mythos 5.2 and Claude Mythos 5.1, such a request might or might not get the 400 that the prefix check returns when the conversation before a replayed `thinking` block was edited.

If your harness makes edits nobody noticed, the 400s can begin later, with or without the move. Before migrating, fix the edits or set `prefix_mismatch_behavior` explicitly.